**Group write operations in the Claude Enterprise Admin API**

Group write operations are the Admin API's `POST` and `DELETE` group endpoints for Claude Enterprise organizations. They cover five actions: creating a group, renaming it, deleting it, adding members, and removing members. All five require an Enterprise Admin API key that holds the `write:rbac_groups` scope. The exception is any group with `source_type: "scim"`. Such a group was provisioned by your identity provider, which owns its name and membership, so the API cannot change it.